**When `/terminal-setup` doesn't edit the Zed keymap**

`/terminal-setup` in Claude Code normally merges a Shift+Enter newline binding into Zed's `keymap.json`, but it leaves the file unchanged in three situations: it can't read or parse the keymap, it can't back the keymap up, or it can't verify the merged result. In each of them, Claude Code prints the keybinding block for you to add yourself. A keymap that is a symlink also calls for adding the keybinding yourself.